Diligence and data room content reaches Claude through SS&C Intralinks, Egnyte or Chronograph, while news and real-time feeds arrive through MT Newswires or Aiera. For expert networks and industry research, the options are Third Bridge, IBISWorld, Guidepoint and GLG. For productivity and collaboration, they are Slack, SharePoint, Microsoft 365, Google Workspace, Box and Asana. Anthropic's guide "Claude for the financial industry" lists each of these among the Model Context Protocol (MCP) connectors relevant to financial services firms.